**Q: I enabled Claude prompt caching and the first call got more expensive. Bug?**

That's expected. The first call writes the prefix to the cache, and writes carry a premium over the base input price. With the default 5-minute TTL (the entry's lifetime), a write costs 1.25×. With the 1-hour TTL, set through `"ttl": "1h"` in `cache_control`, it costs 2×. Savings arrive later, when other requests read the entry at a fraction of base input price.

The 1-hour TTL exists to keep entries alive through the gaps in bursty traffic. Since its write costs double the base price, it needs more reads than the 5-minute TTL to earn that cost back.